# Decision guide: which path variable belongs in a Claude Code skill?

A Claude Code skill often needs to point at a file, and four substitution variables expand to directories. Choose by asking where the file lives.

**The file ships next to `SKILL.md`.** Use `${CLAUDE_SKILL_DIR}`, the directory that contains the skill's `SKILL.md`. Bash injection commands can use it to reach bundled scripts or files whatever the current working directory is. In a plugin skill it resolves to that skill's subdirectory inside the plugin, not to the plugin root.

**The file belongs to the project.** Use `${CLAUDE_PROJECT_DIR}`, which is usually the directory the session started in. A path such as `${CLAUDE_PROJECT_DIR}/.claude/hooks/helper.sh` reaches a project-local script independent of where the skill is installed.

**The file is bundled elsewhere in a plugin.** Use `${CLAUDE_PLUGIN_ROOT}`, the plugin's installation directory. It suits scripts or files anywhere in the plugin, including resources that several of its skills share.

**The file must outlive a plugin update.** Use `${CLAUDE_PLUGIN_DATA}`, the plugin's persistent data directory, which survives updates. Installed dependencies, generated files and caches go here.

| Variable | Expands to | Substituted in |
| :- | :- | :- |
| `${CLAUDE_SKILL_DIR}` | Directory of `SKILL.md` | Skills, including plugin skills |
| `${CLAUDE_PROJECT_DIR}` | Usually the session's starting directory | Skills, wherever they are installed |
| `${CLAUDE_PLUGIN_ROOT}` | Plugin installation directory | Plugin skills only |
| `${CLAUDE_PLUGIN_DATA}` | Plugin persistent data directory | Plugin skills only |

Claude Code performs these substitutions in two places: the skill's markdown content, and Bash rules in the `allowed-tools` frontmatter field. The two plugin variables are replaced in those same two places, provided the skill is a plugin skill.